**Claude Tag gave an escalation the wrong severity. How do I fix it, and can I stop it from making the same call next time?**

Reply in that escalation's thread with the correction and your reason. For example, you might write that ESC-4472 is a P2 because the customer cannot onboard a new team. Claude Tag fixes the severity from your reply, and a wrong owner is corrected the same way. To carry the correction forward, ask Claude to remember it for the channel. Claude Tag then keeps it in channel memory. It remembers the correction when asked, so include that request in your reply.